Scrolling through an agent's activity log, QA analyst Dmitri finds entries with double underscores and wonders where the names come from. The agent was built with the Python Claude Agent SDK and the GitHub MCP (Model Context Protocol) server, following the Claude Cookbook's observability agent notebook of September 12, 2025. That notebook registers the server under the key `github` in the `mcp_servers` dict, and the server's tools show up with the prefix `mcp__github__`. Names in its logs include:

- `mcp__github__search_repositories`
- `mcp__github__list_commits`
- `mcp__github__get_commit`
- `mcp__github__get_file_contents`
- `mcp__github__list_pull_requests`
- `mcp__github__pull_request_read`
- `mcp__github__search_issues`

An entry with that prefix tells Dmitri that the call went to the GitHub server. In `ClaudeAgentOptions`, the notebook refers to the server without any tool name: `allowed_tools=["mcp__github"]`. That option controls permission prompting only; restricting tools takes `disallowed_tools`.